`prompts/00b-judge-setup.md`, titled "00b — Judge setup", is a conditional prompt in the Claude Code Migration Kit (GitHub repository anthropics/code-migration-kit-with-claude-code). It runs after the feasibility gate signs off "migrate" and before Step 1. The trigger is narrow: call #3 of the feasibility report must have found too few public-surface tests to judge parity between the original code and the port, which the prompt calls the common case. Teams whose suite already exercises the public surface, or already lives in a third language, skip the prompt and carry that suite into Step 6 as their judge.